The `tres-upload-tx-header-validation` skill in the TRES Finance plugin for Claude Code states that every column of the bulk transaction upload CSV other than `Fiat Value` is required in the header row, even if a given cell is empty. That makes 16 required columns: `Year`, `Month`, `Day`, `Time`, `Organizational Wallet`, `Participating Wallet`, `Network`, `Direction`, `Financial Action`, `Asset Identifier`, `Amount`, `Fiat Currency`, `Transaction Hash`, `Transfer ID`, `Function Name` and `Method ID`.